**Q: Cmd+f and tmux search can't find earlier output in my Claude Code session anymore. What happened?**

You are most likely in fullscreen rendering, the research-preview mode of the Claude Code CLI. It draws the conversation on the terminal's alternate screen buffer, the way `vim` or `htop` do, rather than in your terminal's scrollback, so searching works differently from the classic renderer.

Press `Ctrl+o` to enter transcript mode. From there you have two options:

- Press `/` to search the conversation.
- Press `[` to write the conversation to your terminal's scrollback.

These keys take the place of `Cmd+f` and tmux search while fullscreen is on. Running `/tui default` returns you to the classic renderer.